**Q: So I built a long-running shell for Claude's bash tool, and it worked great all afternoon. Then one command just sat there and nothing has come back since. What's going on?**

Most likely the command never completed, for example because it is waiting for input. A persistent session for the Claude API bash tool reads from a pipe to a live process, which never reports end-of-file. To find where a command's output stops, the session prints a unique marker, called a sentinel line, after each command and reads until it appears.

When a command doesn't finish, its sentinel is never printed, so the session stays blocked forever. The fix is to give every command a deadline. The bash tool's session also can't run interactive programs such as `vim`, `less`, or password prompts.